Long context pricing on Claude Haiku 5.5 charges higher prices for prompts over 100,000 tokens, and it combines with data residency pricing. When a Claude API request to Claude Haiku 5.5 sets `inference_geo: "us"`, which limits model inference to US-based infrastructure, the 1.1x multiplier is applied to those higher prices as well. A prompt above the 100,000-token threshold therefore pays 1.1 times the long-context price. With `inference_geo: "global"`, the multiplier is not added.